**Q: So the EU AI Act technical documentation is a one-time design write-up you finish before launch, correct?**

Not as Anthropic's Enterprise AI Transformation Guide for Life Sciences describes it. For life sciences AI systems that the EU AI Act classifies as "high-risk," the guide says technical documentation must be maintained throughout the system lifecycle, so the work continues past launch. Design is also only one of five topics. The documentation has to cover design, data characteristics, testing, change logs and instructions for use. The guide directs this to organizations operating in Europe or serving European patients.